**`claude plugin eval init` says `<directory> is not a plugin or skill folder`. I'm at my repo root and the plugin is in a subfolder. Fix?**

Change into the plugin's own root and run it again. That is the directory containing `.claude-plugin/plugin.json`, or the one with the skill's `SKILL.md`.

Claude Code's `init` command writes the eval suite under whatever directory you're working in. From a home directory, or from a repository root whose plugin sits in a subdirectory, it would produce an `evals/` directory the plugin would never see, so it stops with that message.

If you intend to keep the suite in a different location, pass `--eval-dir` to scaffold it there.